**Checking copy against brand voice and building performance reports**

*Does Claude's Marketing plugin have anything ready-made for reviewing copy or reporting on campaigns?*

It has a skill for each. The Marketing plugin adds a set of skills, which are repeatable steps written down for Claude, and two of them match what you describe:

- `/brand-review` reviews content against your brand voice, style guide and messaging pillars.
- `/performance-report` builds a marketing performance report with key metrics, trend analysis, wins and misses, and prioritized recommendations.

Add the plugin first, then type the slash and skill name in any chat to run one. Pick `/brand-review` when you have content to check, and `/performance-report` when you need to report results.